A team that wants to run Claude Managed Agents on its own infrastructure has to ask for access first. The people to contact are its Anthropic account team, who handle requests for self-hosted Claude Managed Agents. Before asking, check whether one of your Claude Console organizations has access already, because signing in and switching to that organization is the route for its members.